**`input_examples` for a tool that goes unused**

Adding `input_examples`, example inputs for a tool, makes the intended use of that tool concrete for Claude in tool use on the Claude API. This is one of two steps to take when Claude never calls a tool that has been defined, since an overly generic schema is a likely cause. The second likely cause is a tool name collision, and the matching step is to check the whole tool list for duplicate names.